You may find that getting one endpoint works while getting another fails, listing fails outright, and new endpoints can't be created. That pattern fits a customer-managed encryption key on the default workspace that Anthropic can't use. With Claude API organization webhooks (beta), get and delete break only for endpoints holding a value encrypted with the key. List breaks entirely if even one such endpoint exists, and create, update, and replace-secret requests usually break across the board. The status is usually `500`.